**Can I use any OpenTelemetry crate version with the Anthropic Rust SDK?**

*I normally take whatever version cargo resolves. Why do the install commands for Anthropic SDK tracing pin the OpenTelemetry crates?*

You can't choose the version freely. With the Anthropic Rust SDK, the version of the OpenTelemetry crates has to match the version written in the name of the Cargo feature that you enable. The feature `opentelemetry-0_33` refers to version 0.33, so the crates must be at 0.33:

```bash
cargo add anthropic --features opentelemetry-0_33
cargo add opentelemetry@0.33 opentelemetry_sdk@0.33 opentelemetry-stdout@0.33
```

Read `0_33` in the feature name as 0.33, and keep the `@0.33` suffix on each crate. The second command is for applications that don't use the OpenTelemetry SDK yet, and it includes the console exporter that prints spans.